A Claude Code plugin that Samuel wrote for five people is about to be used across his whole department. The software architect wants a checklist of what to plan for as it gets bigger.

The advanced example in the plugin-structure skill, within the plugin-dev plugin of Anthropic's claude-plugins-official repository, gives five scaling considerations, each a goal paired with a structural choice. For performance, it uses separate MCP servers for parallel operations. For organization, it uses multi-level directories. Maintainability comes from shared libraries that reduce duplication, and flexibility from environment configs that enable customization. Security rests on layered security hooks and validation.

The example's made-up `enterprise-devops` plugin shows where each one lives: `servers/` for the MCP servers, nested folders such as `commands/ci/`, `lib/` for shared code, `config/environments/` for per-environment settings, and `hooks/hooks.json` for the hooks. Samuel can go through his plugin directory by directory with that mapping.